**Q: I assumed the MCP Progressive Disclosure Working Group would just pick the best way to organize tools and write it into the spec. Isn't that the plan?**

No, it avoids settling on one canonical pattern early. The group does three things. First, it writes down the diverse requirements that Model Context Protocol clients, servers and gateways have for organizing primitives (Tools, Resources, Prompts, Tasks). Second, it supports reference extensions that try out different organization strategies. Third, it passes its recommendations into MCP's SEP process, which is the route such recommendations must take because the working group cannot approve protocol changes itself. Expect documented needs, multiple extensions and recommendations from this group, not one design chosen at the outset.